**Is there anything built into the Claude API that tells me which part of my prompt broke caching? Right now I'm diffing request logs by hand.**

Yes, the feature is called cache diagnostics, and it is stable on the Claude API. It exists for unexpected prompt cache misses, where a request you expected to reuse a cached prefix did not.

You give the API the `id` of your previous response, and it compares that request with the new one. The response then reports where the prompt prefix diverged, naming one of four areas: the model, the system prompt, the tools, or the message history. With the area identified, you can go straight to the code that builds that part of the request and fix the root cause without guessing.